**People in our sales Slack channel find Claude's replies distracting. Is removing the channel from Claude Tag the surest way to make it go quiet?**

No, removal can have the opposite effect. To keep Claude out of a Slack channel, change the channel's Claude Tag settings and turn Claude off. A removed channel has no settings of its own, so it inherits whether Claude is on from elsewhere, such as its Slack workspace. If that inherited value is on, Claude answers the next time someone mentions it in the channel. Removal also can't be undone, and it deletes the channel's sessions and memory. In the Claude Tag API, a beta for Claude Enterprise organizations only, turning Claude off means setting the channel's `enabled` setting to `false`.